Laptops at Noor's logistics company get their required Claude Code plugins through device management, and that works. Yet when engineers start cloud sessions in an Anthropic-hosted environment, the plugins are absent.

The delivery route explains it. Managed settings can reach Claude Code as server-managed settings, as MDM policies, or as a `managed-settings.json` file. In an Anthropic-hosted cloud environment only server-managed settings reach the session. MDM policies and managed settings files stay on the user's machine.

Noor should add `extraKnownMarketplaces` (which registers the plugin catalog) and `enabledPlugins` (which names the plugins) as JSON at **Organization settings > Claude Code > Managed settings** on claude.ai. This requires an Owner role in the Claude organization. The cloud session waits for those settings before it installs plugins. This behavior describes Anthropic-hosted environments, and self-hosted ones are a separate case.